**Q: My understanding is that once regulatory-legal finds a gap, its redraft command goes in and updates our policy document to fix it. Is that how it works?**

No, it leaves your documents alone. The skill in question, in Anthropic's claude-for-legal repository, is:

```
/regulatory-legal:policy-redraft
```

What it produces is a proposed, marked-up redraft of the policy that closes the gap. That redraft is a first draft meant for internal review, and it is not a direct edit to your original policy documents. This fits the plugin's general rule that its outputs are drafts for attorney review, with a lawyer reviewing, verifying and deciding.